**Improving diagram reading without paying only for more thinking**

A developer seeking better results on diagrams could rely on more thinking or could give the model tools for inspecting images. With Claude Opus 5, tools are the more cost-effective choice compared with thinking alone, and the best performance comes when it can repeatedly analyze, crop and visually check its work. Chart and document understanding are also among its vision strengths, along with UI and frontend visual replication. Any prompt tricks written to compensate for earlier models' vision deserve a fresh test, as they might be unnecessary now.